A `browser_state` block is the content block through which your application reports tab information, such as a tab's URL, to Claude's browser use tool (`browser_toolset_20260801`). For the four tab-management members, `new_tab`, `switch_tab`, `close_tab` and `list_tabs`, the result is exactly one such block, with no text and no image. For every other member it is an optional addition to the result's text or image. A `key` call that presses Enter and loads a results page, for instance, can report the tab's updated URL this way.